Tired of night pages, an on-call engineer wants an agent to investigate alerts but hesitates over how much power to give it. Anthropic's incident response agent shows one design, described by Deputy CISO Jason Clinton in his July 21, 2026 article on Anthropic's AI-native software development lifecycle. When an alert fires, Claude starts reviewing the production logs, root-causing the bug and writing the post-mortem. In some cases it writes the code change that fixes the bug.

It cannot deploy that fix automatically. The agent is a single-purpose system account with three permissions: it can write new docs, post in company channels, and access production logs. The fix must come from a separate agent-human reviewer system. Clinton's reason is to contain the blast radius when code is pushed into production, with one or more agents acting as checks on another.